**Q: What exactly do I use as the key names when I add a plugin marketplace to Claude Code's managed settings? Can I label it whatever I like?**

Use the marketplace's own `name` from its `marketplace.json` as the key under `extraKnownMarketplaces`, not a label you make up. Each entry carries a `source` object, and the `source` field inside it names the type, such as `github`. Under `enabledPlugins`, write each plugin as `plugin-name@marketplace-name`.

```json
{
  "extraKnownMarketplaces": {
    "your-marketplace": {
      "source": { "source": "github", "repo": "your-org/your-marketplace" },
      "autoUpdate": true
    }
  },
  "enabledPlugins": {
    "code-formatter@your-marketplace": true
  }
}
```

Here `your-marketplace` appears twice: once as the marketplace key, and again after the `@` in the plugin entry.